**Q: I've built a few conferencing apps, and my habit is to switch audio on as part of the join request. I figured the Zoom Video SDK Windows samples do the same thing. Do they?**

They do not. The pattern that the Zoom plugin's samples reference describes for the Zoom Video SDK on Windows is "Connect audio in callback, not during join". You turn the audio connection off in the join configuration, then start audio once the `onSessionJoin()` callback runs:

```cpp
context.audioOption.connect = false;  // Join config

void onSessionJoin() override {
    sdk->getAudioHelper()->startAudio();  // Connect here
}
```

So `audioOption.connect` stays `false` when the session is joined, and the actual connection happens through the audio helper's `startAudio()` call inside your override of `onSessionJoin()`.